A student building a flashcard generator pasted his Claude API key straight into the program. He wants it out of the code, but isn't sure how the program would find it otherwise.

An environment variable does the job. The Anthropic SDK and the `ant` CLI, Anthropic's command-line tool, both read `ANTHROPIC_API_KEY` automatically. After creating an API key, he sets it in his shell:

```bash
export ANTHROPIC_API_KEY="sk-ant-..."
```

Here `sk-ant-...` stands for his real key. He can then delete the pasted key from the program and run it from that same shell.

This command sets the key for the current shell session only. If he opens a fresh terminal tomorrow, he has to run the export again or arrange for the variable to be set in every new shell. While `ANTHROPIC_API_KEY` is set, credentials from an `ant auth login` sign-in are not used automatically.